**Why a script reads `[REDACTED]` instead of an MCP token in Claude Code**

If a script used to pull an `Authorization` token or another secret out of Claude Code's MCP command output and now gets `[REDACTED]`, the cause is a deliberate change. Claude Code 2.1.346, dated December 11, 2026, started concealing secret values in both headers and environment entries. The command whose output was changed this way is `claude mcp get`.